Thirty days is how long a Jira Cloud dynamic webhook lives before it expires automatically, as the jira-api skill in Anthropic's `claude-tag-plugins` repository notes. An OAuth2 or Connect app that registered such a webhook and wants to keep it past that point has to extend its expiry. The Jira Cloud REST API provides a refresh call for this, sent with the `PUT` method:

```
PUT /rest/api/3/webhook/refresh
```